**Two Engineers Discuss a Blocked Claude Managed Agents Session**

**Priya:** My session is idle with `stop_reason: requires_action`. What does it want from me?

**Tomas:** That stop reason means it's blocked on one of two events, `user.custom_tool_result` or `user.tool_confirmation`. If the agent called one of your custom tools, you send `user.custom_tool_result` to provide the result of that call.

**Priya:** And the other one?

**Tomas:** `user.tool_confirmation` is for a tool call that paused for approval, and it either approves or denies the call.

**Priya:** I'm on `auto`, so I assumed nothing would ever pause.

**Tomas:** Calls pause under `always_ask`, but they also pause under `auto` when the server reached no determination. Your code needs a confirmation path in both cases.

**Priya:** While it was stuck I tried to tighten the agent's constraints with a `system.message`, the event that appends system-level context. It got rejected, even though my primary model is Claude Sonnet 5.5, which supports it.

**Tomas:** In that state the event is accepted only when it trails a tool result event within the same request. On its own, or next to a `user.message`, it's rejected until the pending tool events are resolved.

**Priya:** No exceptions?

**Tomas:** One. With async tools, a `system.message` may also come after a `user.message` in the same request.

**Priya:** So I've now met four event types. Is that everything I can send?

**Tomas:** There are six. You've seen `user.message`, `user.custom_tool_result`, `user.tool_confirmation` and `system.message`. The remaining two are `user.interrupt`, which interrupts a running agent, and `user.define_outcome`, which starts a rubric-graded iterate loop.